# Prompt caching with the Message Batches API: duration and pre-warming

Prompt caching in the Message Batches API comes with one recommendation and one restriction. The recommendation concerns batches whose Claude requests share context: consider the 1-hour cache duration for better cache hit rates, since a batch can take longer than 5 minutes to process. The restriction concerns cache pre-warming through `max_tokens: 0`, which is unsupported in a batch. An ephemeral cache entry written during batch processing would likely expire before the follow-up request runs, so each batched request needs `max_tokens` of at least `1`.